**Which API version applies to Message Batch results?**

*One of our services creates batches with Claude's Message Batches API, and a separate service fetches the output later. I've assumed the fetching service decides which API version the results use. True?*

It's the reverse. The results of a Message Batch use the API version of the request that created the batch. The version is therefore set by your first service at creation time, when it submits the list of Messages requests. When you write the code that reads the results, find out which API version the creating service used and build the reader for that version.